**Why a colleague's course is missing from the report**

Marisol manages a support team, and one agent insists he signed up for a Claude Academy course, yet the company's report has no row for it. He belongs to two organizations and cannot remember which one he was using that day.

The report is built on the Claude API's List Academy Enrollments endpoint, `GET /v1/organizations/academy/enrollments`. An enrollment records one member's progress in one course, and the list includes only current members' enrollments that count toward the organization. An enrollment usually counts toward the organization that the member was signed in to when they enrolled. If the agent was signed in to the other organization, that probably explains the gap.

The endpoint takes an Admin API key with the `read:academy` scope. It serves Claude Enterprise organizations only, not Claude Platform (Claude Console) organizations or those with HIPAA readiness enabled.